Hannah gave the channel `#mobile-app` its own small set of repositories and plugins, expecting it to take the place of the company-wide set. Claude still works with the company-wide repositories there, and she suspects her change didn't save.

It saved. In Claude Tag, a bundle is a grouped set of access that applies at one of three scopes: **Slack** (every connected workspace and channel), a workspace, or a channel. A channel sees the union of every bundle that applies at the channel itself, its workspace and **Slack**. Narrower scopes add to wider ones and don't replace them.

Repository grants and plugins are combined the same way, so `#mobile-app` gets every repository and plugin from any bundle in its chain. Hannah can see the full list, inherited items included, in the **Claude's access** table on the channel's page under the **Channels** tab.